# Update or rotate? Telling two Claude Code agent proxy credential changes apart

A Claude Code agent proxy credential stores a secret that the agent proxy adds to requests from Claude Code sessions to approved external services. The Compliance API activity feed (`GET /v1/compliance/activities`) has four activity types for these credentials. Two mark the start and the end: `ccr_agent_proxy_credential_created` and `ccr_agent_proxy_credential_deleted`. The other two, `ccr_agent_proxy_credential_updated` and `ccr_agent_proxy_credential_rotated`, record different kinds of change, and this guide separates them.

**The name or the allowed hosts need to change.** That is an update. Exactly two settings can be updated: the display name and the allowed host patterns. The feed records `ccr_agent_proxy_credential_updated`, where `updated_fields` lists the settings included in the update, using the names `display_name` and `host_constraint`. The event's `display_name` field holds the name as it stands after the update. Its `host_constraint` array is filled in only if the update changed the host patterns; it holds at most 100 entries, and `host_constraint_truncated` indicates a larger configured set.

**The secret itself needs to change.** An update cannot do this. Rotation is the only way to replace secret material, and the feed records it as `ccr_agent_proxy_credential_rotated`. The replacement receives a new credential identifier but keeps the old credential's name, profile and allowed hosts. Everything that referenced the old credential uses the replacement afterward.

| Question about a credential | Activity type to read |
|---|---|
| Was it renamed? | `ccr_agent_proxy_credential_updated` |
| Did its allowed host patterns change? | `ccr_agent_proxy_credential_updated` |
| Was its secret replaced? | `ccr_agent_proxy_credential_rotated` |
| Why does it have a new ID with the same name? | `ccr_agent_proxy_credential_rotated` |